The Claude for Financial Advisors Individual Contributor License Agreement v2.2 contains a warranty disclaimer in Section 6 (Support and Warranties). Unless applicable law requires otherwise or something else is agreed to in writing, contributors provide their Contributions, meaning the original works they intentionally submit to Anthropic, PBC, on an "AS IS" basis, without warranties or conditions of any kind, either express or implied. The disclaimer covers, without limitation, any warranties or conditions of title, non-infringement, merchantability, or fitness for a particular purpose.